Before sending any traffic, the command-line tool used by a mobile app's translation-upload agent exits with a complaint that its key is malformed. The developer has confirmed that the saved key is correct.

The tool never saw that key. With a Claude Managed Agents (beta) `environment_variable` vault credential, the sandbox contains only an opaque placeholder, and the real value is substituted at egress, as the request leaves. Anything that handles the credential locally works with the placeholder. A client that checks the key's format at startup might reject it, and a client that derives a request signature from the secret, as AWS SigV4 does, generates an invalid signature.

The credential type suits clients that transmit the secret verbatim in an outbound request, in a header or body location that `injection_location` enables. The developer needs a client of that kind, such as a direct API call. Self-hosted sandboxes aren't yet supported.